# The four scopes of a Compliance Access Key

Access to the Claude Compliance API is divided into scopes, the permissions selected when a Claude Enterprise organization creates a Compliance Access Key. There are four: three that read and one that deletes.

The first, `read:compliance_activities`, opens the Activity Feed, the record of organization events. When the key covers the parent organization, the feed includes the parent's events and those of all its linked organizations, meaning the workload organizations beneath it.

Content and people fall under `read:compliance_user_data`. This scope reads user chats, messages, files and projects, along with session metadata and transcripts. It also reads the organization's users, their preferences, and the members of groups.

Deletion has a scope of its own. `delete:compliance_user_data` lets a key remove user chats, files, projects and code artifacts.

The fourth scope, `read:compliance_org_data`, describes organizations. It returns metadata (names, types, roles and groups) and the effective settings in force for organizations under the parent. It also reads an organization's Security posture, which consists of the current results of most of its security controls and the attestations that the response shows.

Two boundaries between the user and organization scopes deserve attention. Groups are organization metadata, but listing users or a group's members takes `read:compliance_user_data`, so a key with only `read:compliance_org_data` sees groups without their membership. The identity of whoever made a Security posture attestation takes both scopes together. With the pair, the key reads a user ID wherever the endpoint returns one.